The close-month skill from Anthropic's Small Business plugin calls for a table in its HTML artifact that holds the reconciliation and the flagged items. Amounts are set in tabular-nums, and every row carries a status pill, a small label showing that row's state. The skill defines three pills: good for a reconciled row, warn for a skipped one, and critical for one that is unresolved.